Who looks at the tokens, and who works out which certificate authorities (CAs) belong on a tunnel? For an MCP tunnel in Claude Enterprise, the tokens fall to the Owner, along with comparing the expected CAs against **Certificates** on the tunnel's page. Compiling those expected CAs is the job of the engineer running the stack. This split between two people is how the **Check each tunnel** procedure works.